**Authentication option: OAuth (members sign in)**

**OAuth (members sign in)** is an **Authentication** choice for a connector in Claude for Government, where a connector links Claude to an external service's Model Context Protocol (MCP) server. Each member signs in on first use, and their tokens stay on their own machine. It is the option to choose when the server's sign-in provider lets apps register themselves, which is known as dynamic client registration.